**`cat` that could wait forever**

*Claude Code flags a `cat` command with `has nothing to read, so it could wait forever`. Should I just rerun it?*

Rerunning the same command leaves the cause in place: that `cat` has no input, which is why it could sit waiting with no end. Ask Claude either to remove the command or to give it input. If the `cat` serves no purpose, removal is the simpler choice. If it was meant to read something, have Claude supply that:

```text
That cat command has nothing to read. Remove it, or give it input.
```

Both fixes work the same way in the Claude Code CLI, the Desktop app and cloud sessions.